Registering an AKS cluster's OIDC issuer with Anthropic, in place of a Microsoft Entra tenant, removes one hop from Claude API authentication. Pods in that Azure Kubernetes Service cluster no longer redeem their projected service account token for an Entra-issued one. They hand the Kubernetes-projected token to Anthropic directly. The Entra-mediated path remains available for teams that register their tenant. The direct flow is the Kubernetes form of Workload Identity Federation, known as WIF with Kubernetes.